`status` is a field on each row of `results.jsonl`, the per-case score file that an eval runner writes in the `/claude-api build-eval` workflow for Claude apps. It takes one of two values: `ok`, or `truncated` when the response hit `max_tokens`. The eval report counts the truncated rows and excludes them from its means, so an answer that was cut off is not scored as a wrong answer.